**Q: I've only been building with Claude for a couple of weeks. I assume Anthropic's Code with Claude event is just for seasoned experts and would go over my head?**

That assumption is mistaken. Anthropic says Code with Claude is designed for software developers, engineers and technical leaders who are building with AI, and it describes sessions for more than one level of experience. In its words: "Whether you're just getting started with Claude or are an experienced builder, you'll find sessions tailored to your level." So the intended audience is technical people building with AI, and that includes newcomers to Claude as well as experienced builders.